**My pipeline runs `ant apply` and it just prints the plan and quits. It works fine on my laptop. What's different?**

Your laptop has an interactive terminal, and the CI runner doesn't. `ant apply`, the `ant` CLI command that creates and updates Claude API resources from files, normally waits for you to approve its plan. With no terminal to ask on, it prints the plan and stops with this message:

```text
cannot ask for confirmation without a terminal; re-run with --yes to apply, or --dry-run to see the plan only
```

Add `--yes` to apply without a confirmation prompt; that flag is required for applying whenever no terminal is present. Use `--dry-run` instead if the job should only show the plan.

```bash
ant apply --yes .
```